**Decision guide: which Stop Work address and credentials fit your platform**

Stop Work is the beta endpoint that shuts down a work item, a unit of work in a self-hosted environment. The path always ends in `/v1/environments/$ENVIRONMENT_ID/work/$WORK_ID/stop`, while the host, the path prefix and the authentication depend on where you reach Claude.

**You call the Claude API directly.** Use `api.anthropic.com` and send your API key as a bearer token.

```bash
curl https://api.anthropic.com/v1/environments/$ENVIRONMENT_ID/work/$WORK_ID/stop \
    -H 'Content-Type: application/json' \
    -H 'anthropic-version: 2026-10-21' \
    -H 'anthropic-beta: managed-agents-2026-04-01' \
    -H "Authorization: Bearer $ANTHROPIC_API_KEY" \
    -d '{}'
```

**You use Claude Platform on AWS.** The host contains the region, and curl signs the request with your AWS credentials. A session token header and a workspace header accompany the signature.

```
https://aws-external-anthropic.$AWS_REGION.api.aws/v1/environments/$ENVIRONMENT_ID/work/$WORK_ID/stop

--aws-sigv4 "aws:amz:$AWS_REGION:aws-external-anthropic"
--user "$AWS_ACCESS_KEY_ID:$AWS_SECRET_ACCESS_KEY"
-H "x-amz-security-token: $AWS_SESSION_TOKEN"
-H "anthropic-workspace-id: $ANTHROPIC_AWS_WORKSPACE_ID"
```

**You use Google Cloud (Anthropic managed).** The host is `claude.googleapis.com`. The project and the workspace are part of the URL, followed by `invoke`, and the bearer token comes from `gcloud`.

```
https://claude.googleapis.com/v1/projects/$ANTHROPIC_GOOGLE_CLOUD_PROJECT/locations/global/workspaces/$ANTHROPIC_GOOGLE_CLOUD_WORKSPACE_ID/invoke/v1/environments/$ENVIRONMENT_ID/work/$WORK_ID/stop

-H "Authorization: Bearer $(gcloud auth application-default print-access-token)"
```

The workspace is the detail that moves around. The AWS request names it in a header, the Google Cloud request names it in the path, and the direct request above does not name it at all.

Everything else carries over unchanged. All three requests send `Content-Type: application/json`, `anthropic-version: 2026-10-21`, `anthropic-beta: managed-agents-2026-04-01` and the body `{}`. The endpoint defines `anthropic-version` and `anthropic-workspace-id` as optional strings and `anthropic-beta` as an optional array of beta values.